**Isn't the check against edited conversation history only a Claude Fable 5.1 thing? We run Claude Opus 5.5 and Claude Sonnet 5.5.**

Both of your models run it too. The preserved thinking prefix check tests whether the conversation before a replayed `thinking` block is unchanged, and Claude Opus 5.5 and Claude Sonnet 5.5 apply the same check as Claude Fable 5.1. On the Claude API, the outcome for an edited history depends on `prefix_mismatch_behavior`:

- With `"error"`, the request fails with a 400.
- With `"drop_block"`, the failing block is dropped with the reason `prefix_binding_mismatch`.
- With the field unset, the response has a `thinking_mismatch_allowed` entry.

This behavior was observed on 2026-09-23 for Claude Opus 5.5 and on 2026-09-29 for Claude Sonnet 5.5.